**We chart skill adoption by team. Should I join on the group's name or its id?**

Join on the id. When you call the Claude Enterprise Get Skill Usage endpoint (`GET /v1/organizations/analytics/skills`) with `group_by[]=rbac_group_id`, each row carries `rbac_group_id`, a tagged RBAC group identifier of the form `rbac_group_...` that is spelled the same way as in the spend-limits API. Without that grouping, the field is absent. Its companion `rbac_group_name` gives the display name when name resolution is available, but it is null if the group was deleted or the name could not be resolved, so `rbac_group_id` is the stable key. Note also that a user counts toward every group held at any point during each covered UTC day, so group rows can sum above organization totals.